**Q: Is there a device policy that restricts which folders people can hand over to Cowork in Claude Desktop?**

Yes, the key is `allowedWorkspaceFolders`. It sets the filepath or filepaths that a user can mount to Cowork, and its type is a JSON array of strings. The default is unrestricted, so nothing is limited until you set it. Administrators on Team or Enterprise plans deploy it like other Claude Desktop system policies: a configuration profile on macOS, or Group Policy or Intune on Windows.

On the Enterprise plan, the control is also available in Organization settings > Capabilities (beta), which needs Claude Desktop 4.29.0 or later. If the policy key is set on a computer, it wins on that computer over the organization setting, even when the policy is less strict.